**`matcher` in a Claude Code hook must be a string**

The `matcher` field of a Claude Code hook names the tools that the hook applies to, and its value has to be one string:

```json
"matcher": "Edit|Write"
```

An array value keeps that hook out of the `/hooks` list. Claude Code reports the entry as an invalid setting when an interactive session starts, and `claude doctor` reports it too. The effect is wider when the array sits under `PreToolUse`, `PermissionRequest`, or `PreSkillShellCommand`, because none of the other hooks in that file load either.